**Blocking on the session's directory: two cautions**

Suppose a Claude Code hook, an automatic handler for a lifecycle event, stops actions depending on which directory the session works from. Two cautions apply. First, the path may be missing from the hook's JSON input, for instance on versions older than v2.1.359, and in that case the hook should block as well. Second, the path is not evidence that the user approved the location, since Claude has the ability to move the session without the user doing it. The field that carries this absolute path is `session_root_dir`.